**In the Claude Managed Agents Slack bot cookbook, do follow-up replies in the thread stay in the same session as the original request?**

They do. In `slack_data_bot.ipynb`, a user mentions the bot with a CSV and gets the report back in the thread, and replies continue that same session. A Claude Managed Agents session persists files, tool state and conversation across turns, so the follow-up reaches an agent that still has the earlier work. The bot is a Slack wrapper around the analyst agent from `data_analyst_agent.ipynb`, which turns a CSV into a narrative HTML report with pandas and plotly. Both notebooks are in the `managed_agents` folder of the anthropics/claude-cookbooks repository.